**We add up the token counts from each Claude API response in our own database. Finance wants to check those totals against what Anthropic bills. Is there a better source of truth?**

The Usage and Cost API, a legacy API supported for Claude Console organizations, addresses both halves of that problem. It supplies precise token counts and usage patterns, so you don't depend solely on counting tokens from responses. It also supports cost reconciliation, meaning your finance and accounting teams can match internal records with Anthropic billing. Usage comes from `/v1/organizations/usage_report/messages` and cost from `/v1/organizations/cost_report`. If you are building this reconciliation from scratch, the Usage and Cost Analytics API (beta) is the recommended choice for new integrations.